# Where a custom tool runs in Claude Managed Agents

Claude Managed Agents has no copy of a custom tool's implementation. The agent requests the call, and the developer's program does the work. This passage follows that exchange in the TypeScript SDK (`@anthropic-ai/sdk`), where the session methods sit under `client.beta`.

The request reaches the client as an `agent.custom_tool_use` event. It carries the tool's `name`, the `input` for the call and an `evaluated_permission` field that says how the client should treat the call. When the call is permitted, the client passes the name and input to a function of its own, written here as `callTool`, and returns whatever that function produced.

The shortest path is a call whose `evaluated_permission` is `"allow"`. Nobody has to approve it, so no `user.tool_confirmation` event is involved, and the output is the whole reply:

```typescript
await client.beta.sessions.events.send(session.id, {
  events: [
    {
      type: "user.custom_tool_result",
      custom_tool_use_id: event.id,
      content: [{ type: "text", text: await callTool(event.name, event.input) }],
    },
  ],
});
```

Three fields make up the result event. `type` identifies it as `user.custom_tool_result`. `custom_tool_use_id` holds the ID of the `agent.custom_tool_use` event being answered, a value such as `"sevt_abc123"`. `content` is an array of blocks, here a single text block. The ID field has a different name from the `tool_use_id` field of a confirmation, and the two are easy to mix up.

The method itself isn't specific to results. `client.beta.sessions.events.send` takes the session ID first and then an object with an `events` array, and tool confirmations travel through exactly the same call. Only the event inside the array changes.